The IT manager of a mid-sized publisher worries that each new system he hooks up to the company's AI agent will force him to rewrite every set of task instructions, and that each fix will need repeating tool by tool.

According to Anthropic's article "Extending Claude's capabilities with skills and MCP servers" (December 2025), keeping the two layers separate makes the architecture composable. MCP (Model Context Protocol) servers handle connectivity to external systems, while skills hold the expertise and workflow logic. A single skill can orchestrate multiple MCP servers, and a single MCP server can support dozens of different skills.

Changes on either side therefore carry over. When he adds a new connection, existing skills can incorporate it. When he refines a skill, it works across all the connected tools.